Ines, a nurse's aide coming off a night shift, wants to link her own medical records to Claude in one sitting, without getting up to hunt for things midway.

Setting up the HealthEx connector (Claude Pro, Max, and Ultra users in the United States) can take a few minutes, and she should have three things ready: a phone, a valid US government ID, and logins for her health portals.

After clicking get started, she chooses Verify with CLEAR, the identity check. It typically asks for a phone number, an email address, a selfie, and pictures of the front and back of the ID. CLEAR moves her from the desktop to her phone with a text code or QR code. When she is done, she is returned automatically to the HealthEx connector experience on the desktop.